**I'm new to writing Claude Code plugins. My monitor needs a setting the user provides, so I put `${user_config.KEY}` in its command, and now it won't start. What should I do instead?**

Monitor commands can't safely reference `${user_config.*}` plugin options, because the substituted value would go to a shell, where characters like backticks or `;` could run as code. Claude Code therefore refuses to start the monitor and reports something like:

```text
Monitor "deploy-status" from plugin deploy-tools references ${user_config.*} in its command. The substituted value would be passed to a shell. Monitor commands cannot safely reference ${user_config.*}; have the monitor script read the value from a config file or prompt instead.
```

Delete the `${user_config.KEY}` reference from the monitor's command, then change the monitor script so it loads the setting from a config file.